**Can I attach a budget to a session that's already running?**

I started a Claude Managed Agents session through the C# SDK and forgot the budget. Which call adds it now?

**Answer:** None does. With Managed Agents (beta), a budget can't be added after the session is created, so the existing session stays without one. The budget has to be part of the `client.Beta.Sessions.Create` request. To run with a budget, create a new session and include it there:

```csharp
var session = await client.Beta.Sessions.Create(new()
{
    Agent = agent.ID,
    EnvironmentID = environment.ID,
    Budget = new() { MaxListCost = new() { Amount = "2500", Currency = "USD" } },
});
```

The amount is in cents, which makes this budget $25.00. The new session can reference the same agent and environment IDs as before.